**When no requirement can be located**

If the requirement behind a nonconformance report (NCR) cannot be located, the claude-for-manufacturing quality register row shows it in two places: the one-line document-and-locator field `requirement_cited` is null, and the row reads `status: blocked`. An NCR that has not yet reached `approved` puts the row at `awaiting_approval` instead. Together with `open` and `closed`, these make up the four allowed values of the `status` field in the quality register record contract from Anthropic's claude-plugins-official repository.